Claude 1 models went through two lifecycle steps on Claude Platform in 2024. Anthropic announced their deprecation on September 4, 2024, and retired them on November 6, 2024. The Instant models were retired in that same November 6, 2024 action, so the retirement covered both Claude 1 and Instant.